The Quality Control Checklist for Initiation Reports, in the initiating-coverage skill of Anthropic's anthropics/financial-services repository, governs the top of page 1. The header must read "INITIATING COVERAGE", not "Company Update". The title must be focused on the investment thesis and not driven by an event, with "Strong Q4 Results" given as the kind to avoid. A rating box shows the rating, price, target price, 52-week range, market cap and EV (enterprise value).